# Support desk script: "Did Anthropic turn us down for EFS?"

Agents at a platform that offers Enterprise Frontier Safeguards (EFS) on Claude Platform can use this script when a customer sees no status and fears a decline. The status comes from `programs.efs` on the customer's user profile.

**What to say first.** "An empty status doesn't tell us whether Anthropic declined you." A `null` value appears when our organization isn't set up for programs or when the customer hasn't been marked as eligible. For a marked user profile, a decline normally shows as `rejected`.

**What to establish.** Find out whether this customer applies to Anthropic directly or is marked by the platform.

**If the customer applies directly:** there is no mark to look for, and the status can be empty until Anthropic approves them. Have an engineer re-read the individual profile without any `user-profiles-` beta. If nothing shows, ask: "Where does your application with Anthropic stand?" In this arrangement the platform gets no eligibility list and marks no one, so a 404 on the newest list version or a 403 on a mark needs no fix.

**If the platform marks the customer:** pass these steps to engineering in order.

1. Re-read the individual profile without betas that start with `user-profiles-`, because some leave out `programs`.
2. Retrieve it with the `platform-efs-attestation-2026-11-05` beta and inspect `policy_attestations`. An entry of type `unspecified` can come from a mark made in the Claude Console, and it counts.
3. Mark the customer if they are unmarked and were found eligible. Never mark a user profile that stands for the whole application.
4. Ask the Anthropic account team if a marked customer's status is still `null`.